**Q: Our setup notes say to export `CLAUDE_CODE_ALWAYS_ENABLE_EFFORT` so Claude Code uses effort. Is that still right? Some of us run Opus 4.5 through Vertex AI.**

Those notes are out of date. Claude Code 2.1.359 (January 5, 2027) removed `CLAUDE_CODE_ALWAYS_ENABLE_EFFORT` because effort became on by default, so you can drop that line. Your Opus 4.5 users have a different variable to set. For Opus 4.5 on Bedrock, Vertex AI or the gateway, use:

```
export CLAUDE_CODE_MODEL_CAPABILITIES=claude-opus-4-5=effort
```

Replace the removed variable with this one on the machines that run Opus 4.5 through Vertex AI.